The `sidePanel` permission lets the Claude in Chrome extension appear as a panel beside any website. `storage` saves preferences so they remain after the browser is closed and reopened, and `unlimitedStorage` allows more local data, such as complex workflow instructions, than Chrome's normal extension limits. `declarativeNetRequestWithHostAccess` lets the extension identify itself to Anthropic's servers, which helps Anthropic understand usage and troubleshoot issues. `nativeMessaging` will let it integrate with other Anthropic products on the computer, like Claude Desktop or Claude Code, once Anthropic enables that capability.